`reconnectMcpServer()` and `toggleMcpServer()` are methods for managing MCP (Model Context Protocol) server connections in the Claude Agent SDK for TypeScript. Version 0.2.21 added both. The same release expanded `McpServerStatus` for richer server introspection with three fields, `config`, `scope` and `tools`, and added a `disabled` status to it.